**Q: PHP here. The very first streamed turn on my Claude message thread finished, yet `$thread->lastMessage()` gave me nothing. Bug?**

Check whether that turn ended in a refusal, meaning `stop_reason: "refusal"`. In the PHP helper for message threads (beta on the Claude API, header `message-threads-2026-08-12`), the last-message accessor doesn't show a refused turn. It keeps returning the response from the turn before, and on a first turn there is none, so you get nothing. The C#, Go, and Java helpers work the same way with `thread.LastMessage`, `thread.LastMessage()`, and `thread.lastMessage()`. Detect the refusal in the stream's events as you read them. Otherwise, on later turns, you could mistake the earlier answer for a reply to the refused message.